`/demand-draft`, a skill in Anthropic's litigation-legal plugin, checks the user's role before a demand letter is sent by reading `## Who's using this` in the plugin's config file `CLAUDE.md`. If the Role is Non-lawyer, it warns that sending the letter creates a record, can trigger statutes and counterclaims, and may waive privileges or constitute admissions. It then asks whether an attorney has reviewed the letter. Claude is told not to mark the letter as sent or execute the send mechanics without an explicit yes.